**Getting complete results from M3 by pulling in slices**

A result of 30 or more rows from an ERP search may be incomplete even though nothing says so. Claude for Manufacturing skills respond by treating such a page as cut off, tightening the filter on date, item or status, and repeating the pull until a page comes back shorter. Any data gathered in slices this way is noted in the data quality report. The rule appears in `shared/erp-connectors.md` because Infor M3 ends its searches at about 30 rows without warning.